`SDKUsageReport.session` in the TypeScript Agent SDK holds Claude Code's running cost and usage totals within the structured `/usage` report (an experimental type, exported from v0.3.273). The values come from the same ledger as `total_cost_usd` and `modelUsage` on `SDKResultMessage`.

```typescript
session: {
  total_cost_usd: number;
  total_api_duration_ms: number;
  total_duration_ms: number;
  total_lines_added: number;
  total_lines_removed: number;
  model_usage: { [modelName: string]: ModelUsage };
};
```

Claude Code calculates `session.total_cost_usd` locally from token counts. It is therefore an estimate, not the amount the plan bills. Usage-credits spend as the server reports it sits in the separate `extra_usage` block.